**Q: Does StockPilot's forecasting skill just send every forecast to a subagent to be safe?**

No. The `forecasting` skill in Anthropic's StockPilot workshop (anthropics/cwc-workshops, an inventory agent for an outdoor-gear retailer) defines two paths and tells the agent to choose between them. Path A has the agent compute the forecast itself through code execution. Path B has it spawn a forecaster subagent, a separate agent that does the analysis. The skill explains that either wrong choice has a cost: "using a subagent when you don't need one wastes turns; skipping it when you do gives you a bad number." Delegating everything would avoid only the second of those costs.